Thinking content and response text come in different fields when the Claude API streams to TypeScript code: thinking is in `event.delta.thinking` and text is in `event.delta.text`. Which field applies depends on `event.delta.type`, which is `thinking_delta` for the first and `text_delta` for the second. Both kinds travel in events of type `content_block_delta`.

```typescript
// stream comes from client.messages.stream(...)
for await (const event of stream) {
  if (event.type !== "content_block_delta") continue;
  if (event.delta.type === "thinking_delta") process.stdout.write(event.delta.thinking);
  if (event.delta.type === "text_delta") process.stdout.write(event.delta.text);
}
```